**`context.callAgent()` as the default for listeners**

`context.callAgent()` is the method that an email listener in Anthropic's email-agent demo (claude-agent-sdk-demos repository) uses to get an AI analysis of an email. The demo's listener-creator skill tells Claude to default to it instead of hard-coded keyword lists unless the filter is purely identity-based. The skill gives four reasons: AI avoids brittle keyword matching, adapts to nuanced language and context, makes better decisions about urgency and categorization, and reduces false positives. It marks this kind of check as the thing to avoid:

```typescript
// const isUrgent = subject.includes("urgent") || subject.includes("asap");
```